# Worked example: saving one registry record in Clinical Trial Forecast

Suppose a sub-agent of the Clinical Trial Forecast skill (anthropics/life-sciences repository) needs the ClinicalTrials.gov record for a trial with the placeholder id NCT01234567. The person allowed web_fetch but no registry connector, so the run has an outside registry route. Had a connector been allowed, the sub-agent would call its get-trial-details tool for the id. In a run with no outside registry route, the attached records would be used.

The sub-agent fetches the record_url given for the trial in the batch file. That address returns the registry's API v2 record, limited to the fields the record shape needs. In this example it returns an error, so the sub-agent fetches the whole record and reports the fallback in its step's problem field:

```
https://clinicaltrials.gov/api/v2/studies/NCT01234567?format=json
```

Right after the fetch, it runs this command and uses the output as `fetched_at`:

```
date -u +%Y-%m-%dT%H:%M:%SZ
```

The record goes into raw/ctgov/NCT01234567.json, in the trial_record shape defined in reference/schemas.json. Values are copied exactly. A date that the registry gives as YYYY-MM stays in that form, and a full date stays YYYY-MM-DD. The status keeps the registry's upper-case form, here RECRUITING, and the phases are written as a list, `["PHASE2"]`.

Because this trial is recruiting, the sub-agent keeps the facility, city and country of every site. The same holds for trials that are not yet recruiting, enrolling by invitation or active, since the competitive-landscape tables come from those sites.

The skill permits one alternative to filling the shape by hand: the sub-agent may save the fetched API v2 study object unchanged as the file's `"trial"` value, and the tools convert it.